**Settings > Usage in the unified Claude experience**

**Settings > Usage**, found at claude.ai/settings/usage, is where a person checks their usage in the unified Claude experience, the version of Claude in which chat and Claude Cowork share one conversation. All activity with Claude counts toward the plan's usage limits. The unified experience is offered on Pro, Max, and Ultra plans, and on Team and Enterprise plans where **Chat and Cowork unified** is turned on.